Managing a watchlist of competitors and analyzing a connected channel with YouTube Analytics are two tasks that Claude can take on through a single marketplace connector. The connector in question is vidIQ, and the claim comes from its Claude marketplace entry, which names competitor watchlist management and YouTube Analytics analysis of connected channels among the things it enables Claude to do.